**Q: I want to run my Claude Managed Agent, which uses a memory store and a couple of skills, under the openshell-policy quickstart. That should work out of the box, shouldn't it?**

No. The `ARCHITECTURE.md` of `managed-agents/self-hosted-sandboxes/openshell-policy`, in Anthropic's claude-quickstarts repository, lists 18 open points, and this is the first of them. The sandbox image has no writable `/mnt/memory`, and the base policy has no network routes for memory or skills. Agents that use memory stores or skills will therefore fail. Before running such an agent in these NVIDIA OpenShell sandboxes, add both missing pieces: a writable `/mnt/memory` in the image, and the memory and skill routes in the policy. The document also says to prove those routes before using such agents.